**`end_turn`: reading the final answer**

`end_turn` is the stop reason that tells a Claude API agent loop that Claude is done. The answer itself lives in `response.content`, which is a list of blocks. To read it, iterate over those blocks, keep the ones where `block.type == "text"`, and take `block.text` from each. After that the loop breaks. This Python branch sits inside the loop's `while True:` body, right after the API call:

```python
if response.stop_reason == "end_turn":
    for block in response.content:
        if block.type == "text":
            print(block.text)
    break
```